Does a Compliance API integration need its own copy of the data? Only when the data has to last longer than the API will hold it. That happens with horizons past 6 years, with a short content policy or custom retention period, under a legal hold on content that may be deleted, for Claude Tag transcripts that disappear with their channel or Slack workspace, and ahead of a hard-delete. Those situations justify export-and-archive. In all others, skip the parallel copy and use on-demand API retrieval.